Being Active does not always mean being open to every customer of the Claude API. Three current models with 1M tokens of context and 128K tokens of max output are limited to verified organizations. For the newest of them, verification comes through Anthropic's verification programs, such as the Cyber Verification Program. These are the Claude Mythos models: version 5.2 with the alias `claude-mythos-5-2`, version 5.1 with `claude-mythos-5-1`, and version 5 with `claude-mythos-5`.